Every laptop at Hana's engineering company already runs Claude Desktop 19.28495.0 or later, so she plans to switch all her Claude Desktop on 3P (third-party) settings to the newer key names. Her setup has one complication: a Claude apps gateway serves those Claude Desktop settings to the devices.

On the gateway, she should keep the earlier names of the six renamed keys. The reason is validation: the Claude apps gateway passes a newer name on without checking its value. So she writes `coworkEgressAllowedHosts` there rather than `allowedEgressHosts`, and likewise `coworkSessionRetentionDays`, `coworkVmDiskSizeGB`, `coworkVmIpv6Enabled`, `coworkEDRIntegration` and `coworkEDRIntegrationVendor`. Her updated devices lose nothing by this, since versions from 19.28495.0 onward read both names and the earlier names have no end date.